Python and TypeScript are the languages to pick if you want an Anthropic SDK class that connects Claude to a browser or a desktop. Each of those SDKs includes one class for webpage work and one for desktop work, and neither class has left beta. They are known as the browser toolset class and the computer toolset class.